**One `page` parameter, two cursors**

`page` is the only parameter needed to navigate `GET /v1/sessions` in Claude Managed Agents (beta), and it works in both directions. Give it the `next_page` cursor from a response to fetch the following page, or the `prev_page` cursor to go back one. Both cursors are opaque. `next_page` is `null` when no more results remain, and `prev_page` is `null` on the first page. A cursor encodes the request's `order`, so reusing it with another `order` returns a 400 error.